**Q: Can someone give me a curl command to enable the Compliance API? I have my key in an environment variable.**

This command calls the Claude API's beta Update Compliance Settings endpoint, `POST /v1/organizations/compliance_settings`, on `api.anthropic.com`:

```bash
curl https://api.anthropic.com/v1/organizations/compliance_settings \
    -H 'Content-Type: application/json' \
    -H 'anthropic-version: 2026-10-21' \
    -H "Authorization: Bearer $ANTHROPIC_API_KEY" \
    -d '{
          "state": {
            "type": "enabled"
          }
        }'
```

The key is read from `ANTHROPIC_API_KEY` and sent as a bearer token in the `Authorization` header. Setting `state` to enabled turns on the Compliance API and begins capturing organization activity events. On success you receive HTTP 200 with the settings object. On Claude Platform on AWS, the request goes to a different host and is signed with SigV4 instead.